Assertion-based client authentication in Claude Platform OAuth (beta) adds three fields to the body of each `POST` to the pushed authorization request (PAR), token and revocation endpoints. `client_id` is the OAuth app's client ID and remains mandatory. `client_assertion_type` has one fixed value, and `client_assertion` holds the JWT that the identity provider issued. In a JSON body, next to the endpoint's own parameters, they look like this:

```json
{
  "client_id": "YOUR_CLIENT_ID",
  "client_assertion_type": "urn:ietf:params:oauth:client-assertion-type:jwt-bearer",
  "client_assertion": "JWT_FROM_YOUR_IDENTITY_PROVIDER"
}
```